Output that sticks to the most probable wording and answers is conservative and more deterministic. Output that varies its phrasing, and in fiction varies the answers themselves, is more creative and diverse. The parameter that moves a language model between these styles is temperature: lowering it favors the first style, and raising it favors the second. This is a general language model concept rather than one specific to Claude.